**Q: How do I stop Claude Sonnet 5.5 from thinking before it starts responding? I'd normally reach for `disabled`.**

On Claude Sonnet 5.5, Anthropic says to use the `between_tools` type instead of `disabled`. To turn off up-front thinking, the reasoning that comes ahead of the response, send this in the request:

```
thinking: {"type": "between_tools"}
```

One condition comes with it: this applies at high effort or below, so check the effort level of the request as well. If existing code sends `disabled` to switch off up-front thinking, change that value to `between_tools` when pointing the code at `claude-sonnet-5-5`.